**Q: IT says the Google Workspace email mismatch is fixed. What do I run to get Claude Code connected again?**

Re-run the single sign-on login in the Claude Code CLI:

```
claude auth login --sso
```

If your organization is a Console organization, use this form instead:

```
claude auth login --console --sso
```

Afterward, confirm that the email matches your provisioned seat, because Claude links a login to a seat by an exact email match. This step is for people whose Claude Code authentication was affected by Google Workspace SCIM provisioning and SAML SSO sending different emails, which can happen on Enterprise plans and in Console organizations that use SCIM provisioning.